**Q: We've had a hold running for a while, two custodians have left, and eventually we'll lift it. How does the `/legal-hold` skill in Anthropic's litigation-legal plugin handle those later stages?**

Two flags cover them. With `--refresh`, the skill in anthropics/claude-for-legal tells Claude to capture changes to scope and custodians, draft the next version of the notice, update `last_refresh` and `next_refresh`, and flag departed custodians such as your two leavers. With `--release`, Claude is to capture the release date and the retention instruction, draft a release notice, and set the `released:` field. Before anything is written, the skill instructs Claude to show you the draft notice and the log diff and to get your confirmation.